**Orchestrator and `spawn-runner` hook: placement with the Agent Proxy**

The orchestrator for Claude Code self-hosted runners, along with the `spawn-runner` hook that starts those runners, produces traffic that skips the self-hosted Agent Proxy. Both need direct access to the Anthropic API. Run them on a machine without sessions, or, in Kubernetes, in a namespace without runners. In either case, keep them outside what the runner egress rule (the network restriction you apply to runners) selects.